The Owner of a game studio's Claude organization learns that several artists without Claude accounts are chatting with Claude privately in Slack at company expense. She wants it stopped today, including for those already mid-trial.

Claude Tag has three controls that stop Claude from answering these DMs on the organization's bill. Each applies to members who have already started, and each changes something beyond these DMs:

1. **Turn on the restriction toggle.** Members without a Claude account in the organization can't use Claude in channels either.
2. **Turn off Allow direct messages.** Members who have connected a Claude account can't DM Claude either.
3. **Turn off the workspace's switch**, which is **Enable Claude Tag in this workspace**, or **Respond in all channels** (or **Respond in channels**) for a workspace following the **Slack** page. Claude stops responding in every channel that follows that switch.

She picks the side effect her studio can accept.